**Do I need a separate branch for every idle stop reason in my Managed Agents stream loop, or can it be shorter?**

For deciding when to exit, one comparison on the stop reason is enough. In TypeScript:

```ts
for await (const event of stream) {
  handle(event)
  if (event.type === 'session.status_terminated') break
  if (event.type === 'session.status_idle') {
    if (event.stop_reason.type === 'requires_action') continue
    break
  }
}
```

Your own `handle(event)` sees each event first. A terminated session ends the loop. An idle with `requires_action` keeps it going because the agent is waiting on your client, and the final `break` catches `end_turn`, `retries_exhausted` and `budget_reached` together. Those three mean different things, so distinguish them after the loop. On a self-hosted sandbox, add one guard: a `requires_action` idle with no pending call means the worker failed, so surface it instead of continuing forever.